**crm-autopilot: handling an attendee who is not in HubSpot**

In the log-call example of the crm-autopilot skill (Anthropic's small-business plugin), each external attendee is looked up in HubSpot by email address. The sample lookup finds `sarah.lin@acme.com` and does not find `ben.rivera@acme.com`. For the missing attendee, the example has Claude announce the creation before writing anything, then create the contact with an `email` and these values:

```
firstname: Ben
lastname: Rivera
company: Acme
```

The company is inferred from the email domain. The new contact is then associated to the deal, Acme Q2 Expansion in the made-up data.